**Q: Response has a web search call but no results block, and `stop_reason` is `tool_use`. There's also a call to my calendar function. Did the search get dropped?**

The search is waiting on you. When Claude calls the web search tool and one of your client tools (tools your own code executes, like that calendar function) in the same group of parallel tool calls, the Messages API holds off on the search. It returns `stop_reason: "tool_use"` instead of `pause_turn`.

Run the calendar function and return its `tool_result` in a new request. The API performs the search during that next request. A request whose last message contains only `tool_result` blocks continues the same turn, which matters if you set `max_uses` to limit searches per turn.